**Avoiding leaks from abort listeners in the Anthropic TypeScript SDK**

Abort listeners can leak, and the CLAUDE.md guide for the Anthropic SDK for TypeScript counts this among the common mistakes. When controllers need to be linked, the instruction is to use `linkAbort`, which hands back a cleanup function that the contributor must then call. Existing code also shows a pattern of constructing the listener in a function of its own. `_makeAbort` follows that pattern, and so does `makeCleanup` in `src/internal/request-signal.ts`.